**Q: Users of our MCP integration for Claude keep complaining that results are all over the place. That has to mean our connector is the problem, surely?**

Not necessarily. Anthropic's "Complete Guide to Building Skills for Claude" says that when an MCP integration comes without skills (folders of instructions that teach Claude workflows), users blame the connector when the real issue is workflow guidance. It lists four other symptoms. Users connect the MCP but don't know what to do next. Support tickets arrive asking "how do I do X with your integration". Each conversation starts from scratch. Results are inconsistent because users prompt differently each time. If those symptoms match what you see, missing workflow guidance is worth considering as the cause.